A federation profile, meaning a Workload Identity Federation profile selected with `ANTHROPIC_PROFILE`, saves the access token that it obtains. Anthropic's beta Terraform provider benefits from that on the Claude API, because `terraform apply` connects twice and the second connection uses the saved token. Setting `ANTHROPIC_FEDERATION_RULE_ID` and the other federation environment variables in place of a profile fails wherever the API accepts an identity token only once. GitHub Actions behaves that way by default.